**Q: Two timestamps on my batch object puzzle me: `cancel_initiated_at` and `archived_at`. What does each mean?**

Both belong to the `MessageBatch` object in the Claude API's Message Batches API, and each is either an RFC 3339 datetime string or null.

`cancel_initiated_at` records the time at which cancellation was initiated for the batch. It is specified only if cancellation was initiated, so a batch for which cancellation was never started has no time there.

`archived_at` records the time at which the batch was archived and its results became unavailable. A timestamp in that field tells you that the results can no longer be obtained, and since when. If you need a batch's results, retrieve them before the batch is archived.